**We want CI, not a human admin, to manage our Anthropic workspaces and service accounts through Terraform. What has to exist first?**

You need two things on the Claude API. The first is a service account whose `organization_role` is `admin`. The second is a Workload Identity Federation rule with the `org:admin` scope that targets that service account. Only the Claude Console can create a rule with that scope, so this step can't come from your Terraform configuration, even though the beta provider has an `anthropic_federation_rule` type.

The pipeline should use it through a federation profile selected with `ANTHROPIC_PROFILE`, not through variables like `ANTHROPIC_FEDERATION_RULE_ID`. A block using this organization-level credential can't set `workspace_id`.